**Your own parent span for Claude SDK calls**

A unit-of-work span is one OpenTelemetry span that your application opens around a request handler, a queue message, or a cron run. In production, make the Claude SDK call inside that span. The SDK's spans then nest beneath it, and so do the Claude API's spans delivered through a Console telemetry destination (Claude API only). Both span sources are in beta. A handler span named `handle_ticket` produces this shape:

```
handle_ticket INTERNAL (yours)
└── anthropic.sessions.create CLIENT (SDK)
    └── anthropic.sessions.create SERVER (API)
```